**So with the Carrefour plugin, Claude helps fill the cart but I complete the order on Carrefour's own site?**

Correct, going by the Carrefour plugin's listing in the Claude marketplace. It says the user finalizes the order in one click on the Carrefour.fr website. The line in French reads "Zéro stress : finalisez en un clic votre commande sur le site Carrefour.fr". The cart is built from your request to Claude, such as a recipe idea or an upcoming event, and the plugin's tools include `add_to_cart`. The final step of placing the order is the one that the listing locates on Carrefour.fr.